`no setting in the server response could be applied as written` is one of the causes that Claude Code can name in its "Remote managed settings failed to load" warning. It means the server did answer, but none of the server-managed settings it returned passed validation. The fix is to ask the administrator to correct the settings on the server. Before Claude Code v2.1.282, the same cause read `server returned invalid settings`.